# Worked Example: Following One Question Through an MCP Client

The Claude Academy course "Building with the Claude API" includes a Python project with a command-line application, a Model Context Protocol (MCP) client and an MCP server. Having both a client and a server in one project is a choice made for teaching, since real projects mostly implement only one of the two. The arrangement does make it possible to trace a request from end to end.

The MCP server in this project offers two tools, `read_doc_contents` and `edit_document`. A user starts the main application and types:

> What is the contents of the report.pdf document?

The request then passes through five stages.

1. **Tool discovery.** The application code asks its MCP client for the tools that the server makes available.
2. **Request to Claude.** Those tools are sent to Claude together with the user's question.
3. **Tool choice.** In this example, Claude decides to use `read_doc_contents`, the document reading tool.
4. **Execution.** The application code runs the tool through the MCP client, passing the tool name and the input that Claude supplied:

```python
async def call_tool(
    self, tool_name: str, tool_input: dict
) -> types.CallToolResult | None:
    return await self.session().call_tool(tool_name, tool_input)
```

5. **Answer.** The tool's result goes back to Claude, which then replies to the user.

The reply contains information about the 20m condenser tower document that was set up on the course's server. The MCP client is active at stages 1 and 4, the two points at which the application needs something from the MCP server. Claude chooses the tool, while the application's code is what has it executed.